**How to run parallel research in the asset-comps skill**

These steps follow the instructions that the asset-comps skill (in Anthropic's anthropics/life-sciences repository) gives Claude for its Research phase.

1. **Check for a subagent tool.** Use one for parallel research if it exists, and spawn several subagents at once where the tooling allows. Doing the research yourself is the fallback, and it requires writing the same files.
2. **Divide the work.** Splitting by category, threat level, data source or any scheme that suits the landscape is acceptable. One subagent is given the subject asset itself, the asset against which competitors are assessed.
3. **Brief each subagent.** Pass the content of `references/00-research-standards.md`, the subject asset profile and the actual list of competitors, never placeholders.
4. **Name the sources.**
   - ChEMBL supplies drug details, mechanism and target information.
   - A trial registry supplies trial design, endpoints and results.
   - FDA documents supply approved labels and safety information, found by web search on accessdata.fda.gov and then fetched.
   - PubMed supplies published efficacy and safety data.
   - Web search fills gaps and finds conference data and recent news.
   - Licensed data supplies pipeline and competitor data where the user has it.
5. **Specify the output.** Findings go into markdown files in `<workdir>/waypoints/`, such as `research-level1-[target].md`. Each file ends with an `## Anomalies` section holding the subagent's `anomaly_flags`, and subagents list any PDFs worth downloading.
6. **Consolidate.** Read the files into `waypoints/findings.json`, whose schema is in `waypoint-schemas.md`, carrying across every quote, source and anomaly. Handle listed PDFs by following Download_Safety.
7. **Check coverage and checkpoint.** Run targeted searches if Level 1 or Level 2 competitors, the marketed and late-stage ones, fall short of their coverage target and the budget allows. Checkpoint with the user before Phase 3.